**Why two runs of the deploy example look different**

You might see the deploy outcome before the release note draft on one run and after it on the next, phrased differently each time. That variation is expected from the Python tutorial client for async tools in Claude Managed Agents, a beta feature that lets you message an agent while a slow custom tool runs. The printed text comes from the agent itself (the tutorial uses `claude-opus-5-6`): the program writes out the text blocks of `agent.message` events as they arrive. Both the draft and the deploy result are usually in there.